Claude Platform on AWS hands three jobs to AWS mechanisms while giving access to the Claude Developer Platform. Authentication uses SigV4, meaning requests are signed with AWS credentials. Access control is handled by AWS IAM. Billing runs through AWS Marketplace. Anthropic operates the service, and it is a separate offering from the partner-operated Amazon Bedrock.